**Q: I'm new to Claude Managed Agents and keep seeing "agent", "environment" and "session". Do I have to build all three from scratch for every job?**

No. The Claude Managed Agents API has three resources, and only one of them is per run. An **agent** is a reusable configuration: the model, the system prompt and the tools. An **environment** is a container template that covers packages and networking. A **session** binds one agent to one environment, mounts whatever files the agent needs, and produces an event stream.

Create the agent and the environment once and reuse them across many sessions. Each session is a single self-contained run, so a new job means a new session. In the Python SDK, the three live under the beta namespace as `client.beta.agents`, `client.beta.environments` and `client.beta.sessions`.